Paulo Arruda, a Staff Engineer at Shopify, described Anthropic's early access process in the February 9, 2026 article on Claude Opus 4.6. Early access gives selected customers a pre-production model days before public launch. Arruda said, "We're not just passive testers — we're partners in development." He added that when testers identify issues or patterns, Anthropic listens and iterates.